An assistant for a game-server hosting company gets one message from an admin: back up the world files and report how many players are online. Claude requests both tools in one response. The player count returns instantly, while the backup takes several minutes. The developer considers sending the count alone and leaving the backup unanswered until it finishes.

On the Claude API, all results for the calls in one response go back together in a single `user` message, and async tools let a slow call fit that rule. With async tools, the slow call is answered with a running result, and its outcome is sent in a later message.

The app therefore sends one `user` message holding two results: the finished player count and a running result for the backup. When the backup ends, the app reports its outcome in a later message.